**Keeping the prompt before reads outside the working directories**

A path like `~/.ssh` sits outside the working directories, and Claude Code prompts before any tool reads it when the session is in Manual mode (`default`) or accept-edits mode. That protection covers the read-only helper agent `repo-scout` too. The prompt can be skipped under auto mode and bypass-permissions mode. For this reason the README of the Champion Kit plugin directs users to the first pair of modes and tells them to avoid the second pair.